**The later steps of initialization in the clinical-trial-protocol skill, in order**

The clinical-trial-protocol skill in the anthropics/healthcare GitHub repository drafts preliminary trial protocols for an intervention, which is either a medical device or a drug. Once Claude has asked which type applies, collected the basic details and offered a custom template, the initialization instructions continue in this sequence.

**Step 2.6, optional discovery questions.** Claude is to ask these only when clarity requires it. Whatever they settle is later stored in the `discovery_clarifications` object, which can hold `phase` (for drugs), `setting` (hospital, home or ambulatory, for example), `mechanism`, `comparator` (such as placebo, standard of care or active control) and `additional_details`. Fields that were never clarified stay out, and if nothing was asked the object may be omitted or left as `{}`.

**Step 3, the identifier.** The intervention name is made file-safe: letters go to lowercase, spaces become hyphens, and special characters are stripped. "Pembrolizumab" yields "pembrolizumab", and "CardioSync Pacemaker" yields "cardiosync-pacemaker".

**Step 4, the metadata file.** Claude writes `waypoints/intervention_metadata.json`, roughly 1KB of JSON that all subsequent steps of the skill rely on for the intervention metadata.

**Step 5, the confirmation.** A message reports the intervention name, the type (Device/Drug) and the path where the metadata was saved. It lists two ways forward, which are running Step 1 (Research Similar Protocols) or running the full orchestrated workflow of the main clinical-trial-protocol skill.

One error case is covered. If `waypoints/intervention_metadata.json` already exists, Claude is to show the existing intervention information and offer three choices: (a) continue with the existing intervention, (b) create a new intervention, or (c) update the existing metadata.